StockPilot's reorder-policy skill, from Anthropic's `anthropics/cwc-workshops` repository, tells Claude which CSV file supplies each basic input for a reorder decision. The value `on_hand` (current stock) is the SKU's latest row in `/mnt/user/data/stock_levels.csv`, summed across warehouses unless the task concerns a specific warehouse. The value `reorder_point` is read from `/mnt/user/data/products.csv`. For `avg_daily_sales`, Claude is told to take the mean of `units_sold` over the last 14 days in `/mnt/user/data/sales_history.csv`.